A launch checklist for a wedding-planning service contains one unfinished item: "enable Portuguese on both Claude integrations." One integration calls the Messages API to draft vendor emails, and the other uses Managed Agents on the Claude API to assemble event timelines.

The item can be crossed off without a configuration change. Multilingual support is always on for the Messages API and always on for Managed Agents, so neither integration has anything to enable. The remaining work is to state the output language, which production applications should do explicitly. The system prompt is the most reliable place, since it keeps the instruction stable across every turn. With the Python SDK and Claude Opus 5.6:

```python
client = anthropic.Anthropic()

message = client.messages.create(
    model="claude-opus-5-6",
    max_tokens=1024,
    system="Always respond in Brazilian Portuguese, regardless of the language the user writes in.",
    messages=[{"role": "user", "content": "Draft an email asking the florist for a quote."}],
)

print(message.content)
```